Headstart, an AI-native software development company, can quote clients timelines that are 10x faster than industry standard and consistently deliver on them by using Claude, according to Anthropic's case study on the company. The case study gives one project as an example: Headstart completed in two weeks what the client's CTO (chief technology officer) had estimated would take 4-8 months.